**What changes at renewal for older Claude Enterprise contracts**

At their next renewal, Claude Enterprise organizations on either legacy plan type move to the single Enterprise seat. The move does not cover HIPAA-ready organizations, which are ineligible for that billing model and retain Chat and Chat + Claude Code as separate seat types. Apart from that exception, an organization signing a new contract cannot obtain the older seats. The legacy seats in question are Chat-only seats and Standard/Premium seats.